Before a client pitch, a consultant gets a new laptop and needs the presentation and mockups she built with Claude, so that she can keep giving feedback on them.

An export from Claude Desktop on third-party (3P), a zip file made on the old device and imported on the new one, carries designs and slide decks when both devices run Claude Desktop 18.19841.0 or later. They are imported only if her administrator has turned on Design and Slides, and she then finds them under **Artifacts**. The comments on them don't move. If she needs those comments, the administrator should copy her data instead.

One more step comes before new feedback. To send a comment to Claude from an imported design's or deck's own page, she first continues the imported chat or task that made that design or deck.